Under the nda-review skill of Anthropic's commercial-legal plugin (claude-for-legal repository), a non-lawyer who has not reviewed a GREEN (route to signature) NDA with an attorney gets a 1-page brief from Claude to bring to one. The brief covers the counterparty, the NDA's direction (mutual or one-way), the playbook checks that were run, anything the playbook didn't cover, what could go wrong if the agreement is signed as-is, and the three things to ask the attorney.